The 90-day requirement applies to a certificate authority (CA) that you supply to MCP tunnel setup in Claude Enterprise: the CA must be able to issue a server certificate for that certificate's full 90 days. If it can't, and setup fails with `the CA that you supply is not usable`, follow the procedure to replace your own CA. Revoke nothing at this point if the refused CA is the one in use.